Hana runs a small open-source project whose design proposals sit in GitHub issues. Half of one proposal is in a linked document, two people keep overwriting each other's edits, and nobody knows whether it was approved. She looks for a project that moved away from this setup.

The Model Context Protocol (MCP) did so with SEP-1850, accepted on 2025-11-28, which moved its proposals, called SEPs, into markdown files reviewed through pull requests. It named four problems with the issue-based process. Content was scattered across issues, linked documents and pull requests, which made review and archival difficult. Long specifications in issue bodies were hard to edit iteratively or with several contributors. Issues lacked the version control of Git-managed files. The process also had no clear mechanism for tracking status transitions and keeping different sources of truth consistent. Hana can compare her own symptoms against that list.